**Our authorization server only accepts traffic from allowlisted source IPs, and OAuth keeps failing for the MCP server behind our Claude Platform MCP tunnel. Is allowlisting Anthropic's egress ranges the only way out?**

There is an alternative. The flow fails because Anthropic's back end has to reach `/token`, `/register` and the discovery endpoints, and your allowlist blocks it. With MCP tunnels (research preview on Claude Platform), you can send those backend-to-backend calls through the tunnel. The browser-facing `/authorize` endpoint stays on your existing public hostname, which the allowlist already includes.

Setup takes three steps: add a proxy route for the authorization server, serve discovery metadata that splits the endpoints between the two hostnames, and make the MCP server name the tunnel hostname as its authorization server.